**My understanding is that AES's Claude-based system can go through hundreds of pages of safety paperwork and write the audit report itself. Right?**

That's correct. Anthropic's case study says the multi-agent auditing system that the energy company AES built with Claude on Google Cloud can process hundreds of pages of safety documentation, evaluate compliance, and generate comprehensive audit reports. "Multi-agent" refers to its design, in which different AI agents handle document processing, task breakdown and report generation. AES uses Google Cloud's infrastructure to deploy and scale the system, which automates the company's internal safety audit process.